`claude mcp add --transport http` connects Claude Code to an MCP server that uses the Streamable HTTP transport. It takes a name and the server's URL:

```bash
claude mcp add --transport http rooms-http \
  http://localhost:8000/mcp
```

The `--transport http` option tells Claude Code that the server uses Streamable HTTP. The name, `rooms-http` in this example, is the developer's choice. If the first terminal is busy running the server, run the command in a second terminal.